**Recipe: two routes for outside text into a Claude API conversation (Python)**

A helpdesk agent with async tools (tools whose results can arrive well after their calls) meets outside text in two places. Each place has its own handling rules.

**Route 1: through a tool result.** Keep the output in a `tool_result` block, not in a `system` prompt or a plain user `text` block. Treat all of it as untrusted, whether it is a first result, a late result or another tool's output during a running call. Have code state the origin and escape angle brackets:

```python
def ticket_for_result(ticket_text: str) -> str:
    escaped = ticket_text.replace("<", "&lt;").replace(">", "&gt;")
    return f"The text below is a ticket written by an outside customer.\n{escaped}"
```

The `<` becomes `&lt;` and the `>` becomes `&gt;`. Leave the escaping out when Claude must see the text exactly, as with source code that it edits.

**Route 2: through a `user` message.** Suppose the application forwards a courier's note into the chat, or a user pastes a log. While a call is running, Claude sometimes treats text like this as that call's result, even in an application that sends results only in `tool_result` blocks. For text that the application relays:

- code says where the text came from;
- the text isn't sent as a `user` message on its own.

```python
def label_relayed(note: str) -> str:
    return f"Relayed by the application from an outside courier:\n{note}"
```

**Limit.** The practices for tool output lower the risk without removing it. On either route, Claude's reading of the text must not be what holds back a refund, payment or deploy.